**Hackathon this weekend, two days to connect Claude to our helpdesk for ticket routing. What's the quickest route, and where could it bite us?**

Go pull-based, provided your ticketing system's APIs support it, since it is the easier of the two integrations to implement. Your code asks the support ticket system for the newest tickets on a schedule that you define, has Claude classify them, and routes them during that same pull. The risk sits in the schedule. A frequency set too high might hit the ticket system with calls it didn't need, while one set too low might leave routing overly slow. You will still need to wrap the script in a service. The alternative, push-based routing through webhooks, requires a public endpoint.